**What's in the output of the Managed Agents security check, and how would I know if it skipped something?**

The report says so directly. When `/claude-api managed-agents-secure` finishes comparing an agent in Claude Managed Agents (beta) with the guide "Secure your Managed Agents deployment", its report has three kinds of content:

- each setting to change, paired with the recommended value
- the questions that only you can answer
- what the skill did not read

The third item shows the limits of the check. Because this subcommand of the `claude-api` skill bundled with Claude Code changes nothing, applying the recommended values is your job.